Two engineers at a game studio are reviewing a pull request for their player-chat moderation tool, which uses Claude Haiku 4.5 on AWS. One module contains a short model string and another contains a much longer one. The reviewer assumes that one of them is a typo and proposes a single shared constant.

Both strings are valid, because Claude Haiku 4.5 has two separate Amazon Bedrock model IDs:

- `anthropic.claude-haiku-4-5` is the ID on the main Amazon Bedrock offering.
- `global.anthropic.claude-haiku-4-5-20251001-v1:0` is the ID on the `bedrock-runtime` endpoint, which provides the InvokeModel and Converse APIs.

The review question is which endpoint each module calls. A module built on InvokeModel or Converse takes the long ID that starts with `global.`, and a module on the main Bedrock offering takes the short one. If the tool uses both routes, it keeps two constants.